**Q: Am I right that the Claude Security plugin's GitHub Action only ever looks at pull requests? I wanted a scheduled scan too.**

No, pull requests are only one of its two cases. The plugin's GitHub Action runs a skill named ci-review, which works unattended inside the Action's job. On a pull request, ci-review scans the changes in that pull request. On any other event, such as a schedule or a manual run, it scans the branch that the job has checked out, which covers your scheduled scan. In both cases the skill leaves its report for the later steps of the same job.